**Before I start coding: which params struct and which method handle a Claude request that manages its own context in Go?**

The struct is `anthropic.BetaMessageNewParams` and the method is `client.Beta.Messages.New(ctx, params)`. Context editing and compaction are both beta features of the Claude API, so the Anthropic Go SDK exposes them on the beta client. The request needs a `ContextManagement` value listing the edits you want, plus an entry in `Betas` that matches those edits. This example uses compaction:

```go
params := anthropic.BetaMessageNewParams{
    Model:     "claude-opus-5-6",
    MaxTokens: 16000,
    Betas:     []anthropic.AnthropicBeta{"compact-2026-01-12"},
    ContextManagement: anthropic.BetaContextManagementConfigParam{
        Edits: []anthropic.BetaContextManagementConfigEditUnionParam{
            {OfCompact20260112: &anthropic.BetaCompact20260112EditParam{}},
        },
    },
    Messages: []anthropic.BetaMessageParam{ /* ... */ },
}
resp, err := client.Beta.Messages.New(ctx, params)
```

The edits that clear tool results or thinking take `context-management-2025-06-27` in `Betas` instead.